Anthropic's deprecation notice for Claude Sonnet 4.5, published in its changelog on September 30, 2026, explained how affected users are told about the change. It said that "anyone affected hears from us by email." The change in question is the retirement of Claude Sonnet 4.5 on the Claude API, which the notice scheduled for November 30, 2026.